Some models can't be checked for zero data retention (ZDR) ahead of time on Amazon Bedrock. When you prepare an AWS account to offer ZDR to end customers and the lookup of a model's effective and allowed retention modes turns up nothing, postpone that model: change the mode to `none` first, and test it afterward. The lookup belongs to `bedrock-mantle` alone, and a missing model might be one that Bedrock serves only through `bedrock-runtime`.